**How a personal GitHub account ends up linked to a Claude organization**

By default, a member of a Claude Team or Enterprise organization who signs in with GitHub lets Claude link any account they own that already has the Claude GitHub App installed, and that can include their personal account. This path is called a member connection. The other default path begins on the Git providers page, where an Owner or Claude Ship admin presses **Connect** or **Add organization** in the GitHub section and installs the app on an organization that they own. That one is the Owner connection.